**How do I detect a refused turn in a Claude Managed Agents session?**

I follow the session's event stream and only test `stop_reason.type`. Is that enough?

**Answer:** No, check two fields. In Claude Managed Agents, which is in beta on the Claude API and Claude Platform on AWS, a refused turn ends and the session goes idle. You see this as a `session.status_idle` event in the session's stream. Treat the turn as refused if either `stop_reason.type` or `stop_details.type` on that event is `"refusal"`.

Neither field is sufficient alone. On a refused turn, `stop_reason.type` can be `"end_turn"`, so your current test can miss it. In the other direction, `stop_details` can be `null` on a refused turn, just as it is on any other turn.